**I flip between a work organization and my personal account. Do my widgets keep their data?**

It depends on what each widget uses. Switching to another account or organization erases what you entered in a custom Claude for iOS widget if that widget uses a connected app or your location, or gets its content from a scheduled task or a chat.

Other widgets keep your entries until you switch back. A simple water tracker with none of those connections still has its count when you return, while a widget that uses your location loses what you entered. Signing out is different: it erases entries in every widget. Custom widgets are in beta on Pro, Max, and Ultra.